A warehouse inventory agent streams its replies and runs every tool call it finds in them. On one turn, the first model asked for a stock lookup and later refused, and a second model took over. The developer wonders whether the next request should answer that early lookup.

It shouldn't. Under server-side fallback on the Claude API (beta, header `server-side-fallback-2026-07-01`), a `fallback` block marks the handover. When the assistant turn goes back after a mid-stream refusal, any `tool_use` block positioned before the last `fallback` block is removed, and no `tool_result` is sent for it.

Server tool calls follow a different rule. A `server_tool_use` block before the last `fallback` block stays, together with its result. If it has no result, it is dropped. Blocks after the last `fallback` block are all kept, so the second model's tool calls remain in the turn.